**Latency search first, eval hill-climb second**

The latency search and the eval hill-climb loop split the work of making a Claude-powered app faster. The search measures model, effort and thinking together, then tries the remaining changes in combination on the best of those settings. The hill-climb loop makes one change per round, so it cannot do that. Its contributions are its saved state and the climbing of prompt-text changes, which begins once the search has fixed the model and effort.